Text editing, web fetching and code execution tools for Claude were supported in the Anthropic C# SDK from 2025-10-27. The text editor tool was `text_editor_20250728`, the web fetch tool was `web_fetch_20250910`, and the code execution tool was `code-execution-2025-08-26`, which is written with hyphens rather than underscores. Documents in tool results and Search Result Content Blocks arrived in the same release, version 0.1.0.